The ci-review skill is part of the Claude Security plugin for Claude Code and lives at `plugins/claude-security/skills/ci-review/SKILL.md` in the GitHub repository anthropics/claude-plugins-official. It is the scan that the plugin's GitHub Action runs. Its frontmatter sets `disable-model-invocation` to `true` and lists three allowed tools: Read, Glob and Grep.

```yaml
---
name: ci-review
description: "The scan that the plugin's GitHub Action runs."
disable-model-invocation: true
allowed-tools:
  - Read
  - Glob
  - Grep
---
```